**Getting Claude to group its tool calls into one message**

Developers using Claude with Amazon Bedrock sometimes want several tool calls to come back in a single message, yet some Claude versions often send them one after another. The odds of grouped calls improve greatly when Claude is given one extra tool, written by the developer, whose purpose is to invoke several other tools at the same time. It raises the likelihood rather than guaranteeing the result. This extra tool is known as a batch tool.